Priya runs platform engineering at a logistics firm. Her team built several MCP (Model Context Protocol) servers that query shipment data, and they all sit on the company's internal network. She wants Claude to use them, but the only idea raised so far is to give each server a public address and open a hole in the firewall, which she refuses to do.

MCP Tunnels fits this need. It securely connects Claude to MCP servers that run in an organization's private network, and it does so without opening inbound ports or exposing those services to the internet. Priya should plan around two conditions. MCP Tunnels is currently in private beta, and it depends on Cloudflare's Tunnel service to carry the connection between Claude and the internal servers.